**Questions and answers: Seth Hain of Epic on opening AI to employees**

These answers come from remarks that Seth Hain, SVP of R&D at Epic, made to Anthropic's Jonathan Dahlberg at Anthropic's "The Briefing: Enterprise Agents." Epic is the healthcare technology company behind MyChart.

*How far had adoption gone among Epic's customers?*
Hain put it at 85%: that share of the organizations Epic works with was already using AI in production, he said, and he cited it as a sign that things were moving quickly.

*What did he tell enterprise leaders to do first?*
Leaders need to be spending time in AI, he said, both at work and in their personal lives. If a leader was not yet doing that, Hain wanted it to change immediately.

*What came second?*
He told leaders to examine their governance processes and confirm that no unnecessary roadblocks stood in the way.

*Why did he bring up Excel?*
It was a hypothetical comparison for withholding AI from employees. Hain asked listeners to imagine an organization that refused to give its staff Excel because it did not trust them to understand enough math and statistics to analyze data with it. He argued that this would not be a recipe for long-term success, and that keeping AI from employees would not be either.

*How did he summarize his advice?*
His summary was one sentence: "Start with leadership, and open the door to exploration."